A newsroom's archive-tagging job reuses the request template from its live site, where declined requests pass automatically to a backup model. Submitted in bulk, the job misbehaves: in one environment it can't be created, and in another it starts but those items fail.

The template sets `fallbacks`, the server-side fallback parameter, and Claude API batches don't accept it. The symptom depends on the beta. With a `server-side-fallback` beta, creating the batch fails with a 400 error that names the offending request. Without that beta, the request that set `fallbacks` comes back as an errored result.

The remedy is to strip `fallbacks` from every request before building the batch. Refusals then appear as results with `result.type: "succeeded"` and a message whose `stop_reason` is `"refusal"`, and the job collects those and retries them itself.